Moving a request for a Managed Agents session thread between the Claude API, Claude Platform on AWS and Google Cloud (Anthropic managed) changes the base URL and the authentication, but two header values stay identical in the Get Session Thread examples. The version is `2026-10-21`, carried in `anthropic-version`, and the beta name is `managed-agents-2026-04-01`, carried in `anthropic-beta`.